Four forecast lines, each paired with a percentage, make up the projected financial model of an equity research initiation report: revenue and growth, gross profit and margin, EBITDA and margin, and free cash flow and FCF margin. They run across five estimate columns, from 2025E through 2029E, under a heading that asks for 3-5 years of projections. This layout comes from the report template in the initiating-coverage skill, which belongs to the equity-research plugin in Anthropic's anthropics/financial-services repository on GitHub.